Halving the price of Claude requests is possible when they are sent as batch requests, because batch processing carries a 50 percent discount. Controlling capacity is a separate job. An administrator who wants to see which rate limits are configured for the organization, or to set a rate limit on a workspace, uses Claude Platform's Rate Limits API.